A curriculum director in a U.S. school district wants an AI tool for teachers that knows the state's standards. The budget is tight, so her first questions are what it costs and for how long.

Claude for Teachers is available to U.S. K-12 schools and districts as an Enterprise offering. It is free for qualifying organizations through July 30, 2028, so the district would need to qualify and should plan around that date. The offering includes premium Claude capabilities such as teaching skills grounded in learning science and a direct connection to academic standards in all 50 states. Because every state is covered, her state's standards are among them. Anthropic announced the availability in "Claude for Teachers, now available for U.S. K-12 schools and districts."